All 17 member tools of Claude's computer use toolset start out enabled, `zoom` among them, and none has deferred loading turned on. To change either default for one action, a developer lists that action by name in the `configs` parameter of the `computer_toolset_20260801` entry. Under that name, `enabled` (default `true`) switches the member on or off, while `defer_loading` (default `false`) serves tool search. Only the members being changed need to appear, because omitted ones stay at their defaults.